A newly hired assistant professor of chemistry wants a picture of next year's funding choices but is unsure what to type to get one. A tested starting point for a chat with Claude on Claude.ai is this prompt:

```
I'm planning grant submissions for next year and there are a lot of funders to choose between. Can you show me the tradeoffs in a way I can actually see — like, which ones are long shots for big money versus safer bets for smaller awards? Flag anything with a deadline coming up soon.
```

The wording asks to see the tradeoffs, names the two competing pulls, and requests a flag on near deadlines. Claude answers with a chart in the conversation. She can attach a spreadsheet of amounts, rough success rates and deadlines so that the chart reflects her own list.